Monitoring in the Claude Console improved in two steps for someone holding the Developer role in 2025. Checking 429 error rates, or viewing data by the hour or minute, became possible on May 22, 2025 through the Usage page, which that role could already open. One page stayed closed to the role until June 23, 2025, when access was granted: the Cost page.